**Showing a subagent's draft while the model is still generating**

An interface can display a subagent's words incrementally in Claude Managed Agents (beta). The client connects to that subagent's thread stream, using the session id and thread id, and opts in exactly as it would on the session-level stream. Nothing other than plain assistant text is previewed, so the subagent has to be writing such text. The opt-in is the query parameter `event_deltas[]` set to `agent.message`:

```
GET /v1/sessions/{sid}/threads/{tid}/stream?event_deltas%5B%5D=agent.message
```